The team behind a farm irrigation controller tags commits by hand whenever Claude Code helped write them. People forget the tag, and the repository history says nothing about how often anyone opened a session or accepted a tool's action.

For an organization that uses the Claude Platform, the Claude Code Analytics API measures this directly. It tracks Claude Code sessions, code changes and tool usage, reported as daily metrics for each user: sessions, lines of code, commits, pull requests, tool acceptance and estimated cost by model. That covers what the tags tried to capture, plus the session and tool figures they could not.

To call it, the team needs a Console Admin API key (`sk-ant-admin01-...`). An organization admin creates one on the Admin keys page in the Claude Console, and a scheduled script can then collect each day's numbers in place of the tagging habit.